A teaching assistant is preparing a workshop demo and wants the test run to send more requests at the same time than it does out of the box. She is looking for the setting that controls this.

She is running the classification evaluation from Anthropic's claude-cookbooks repository, which uses Promptfoo to call the API. The relevant setting is concurrency, the number of requests in progress at once. Promptfoo's default is 4, and that is what applies with the plain command `npx promptfoo@latest eval`.

To increase it, she adds the `-j` flag followed by a number. The evaluation's README shows 25:

```
npx promptfoo@latest eval -j 25
```

As with the plain command, she runs it from the `evaluation` directory, after defining the environment variables `ANTHROPIC_API_KEY` and `VOYAGE_API_KEY`.